**Some of our marks are handled by local agents abroad, and a few records are missing dates. How does the claude-for-legal portfolio report treat those?**

They get their own sections in the output of `/ip-legal:portfolio --report`, part of the ip-legal plugin in Anthropic's claude-for-legal repository. Agent-managed assets appear under 🌐 with the local agent's name and an instruction to confirm directly with that agent. Where no local agent is recorded, the entry says to add one with `--update`.

Records with gaps appear under ❓ unknown. Each entry names the missing field that prevents a deadline from being computed, and the section directs you to confirm with the IP management system, USPTO TSDR or the relevant registry before relying on the report.